**snapchat-ads-app-measurement**

snapchat-ads-app-measurement is a review skill included in the Snapchat Ads – Automations.app plugin, which is listed in the Claude marketplace on claude.com. Working from aggregate reports, the skill reviews three areas: Snapchat Ads app acquisition, the install-to-event funnel, and app attribution setup. The plugin offers 12 Snapchat Ads skills in total, and this is one of them.